A greenhouse-automation developer wants a weekly chart of where his agent's actions come from: its standard abilities, an outside sensor service, or the valve controls that he wrote himself. He has been matching tool names against a hand-kept list.

Managed Agents on the Claude API (beta) already separates these in the session event stream at `GET /v1/sessions/{session_id}/events/stream`, with distinct event types for each kind of tool:

- Built-in agent tools produce `BetaManagedAgentsAgentToolUseEvent` for the invocation and `BetaManagedAgentsAgentToolResultEvent` for the result.
- Tools provided by an MCP server produce `BetaManagedAgentsAgentMCPToolUseEvent` and `BetaManagedAgentsAgentMCPToolResultEvent`.
- Custom tools produce `BetaManagedAgentsAgentCustomToolUseEvent` when the agent calls them, and the client supplies the result in `user.custom_tool_result`.

He can drop the list and count events by type, which sorts each call into one of the three categories.